# Decision guide: when and how many examples to give Claude

Examples in a prompt are pairs of a sample input and the ideal output for it. They guide Claude's responses, and supplying them ranks among the most effective prompt engineering techniques. The names follow the count: one-shot prompting uses one pair, and multi-shot prompting uses several. The questions below help decide what a given prompt needs.

**Does the task call for structured output?**
If Claude must return a JSON object or a detailed report, include an example. A written description of the format states the rules, while a sample shows exactly what good output looks like. Examples are especially valuable in this situation.

**Are there inputs that are easy to get wrong?**
Edge cases are inputs that might be misjudged, such as a sarcastic message in a task that sorts text into positive and negative. Multi-shot prompting is at its strongest here. Aim the examples at the cases Claude might struggle with or misclassify.

**Is this the first version of the prompt?**
Start with one example. More pairs can follow when they are needed.

**Has the prompt been tested?**
Work in rounds: evaluate the prompt, study the results, add an example based on what they reveal, and evaluate again.

| Situation | Choice |
|---|---|
| New prompt | One-shot, kept simple |
| Output is JSON or a detailed report | Show a sample of good output instead of only describing it |
| Certain tricky inputs are misclassified | Multi-shot, focused on those edge cases |
| Evaluation results are available | Add examples based on them, then test again |